**What is inside the Flai Google plugin: comparing its three parts**

FlaiData's Flai Google plugin, listed in the Claude marketplace, includes three named items: Ads, Analytics and google-reporting. The listing describes them in two different ways. For Ads and Analytics it says where they run, and for google-reporting it says what work is done.

Ads and Analytics form a pair. Both are marked "Runs on your computer", which places them on the user's own machine. Their names echo the two Google products that the plugin covers, Google Ads and Google Analytics.

The third item, google-reporting, is described by its tasks. Its description reads: "Analyze Google Analytics and Google Ads, compare campaign performance, and explain trends using the connected read-only tools." That sentence names three activities, which are analysis of the two Google products, comparison of how campaigns perform, and explanation of trends. It also sets the means: google-reporting works through the connected tools, and those tools are read-only.

| Item | What the listing states |
|---|---|
| Ads | Runs on the user's computer |
| Analytics | Runs on the user's computer |
| google-reporting | Analyzes Google Analytics and Google Ads, compares campaign performance and explains trends with the connected read-only tools |

All three items belong to one plugin, which FlaiData offers as free and open source. The marketplace places it in the Marketing and APIs categories.